A teaching assistant in an introductory proofs course keeps seeing the same confusion. Students assume that restricting a statement to fewer objects always makes it easier, or always makes it harder, and she wants a precise rule to put on the board.

Pattern 58, "Quantifier direction on domain size", in the math-olympiad plugin's `verifier_patterns.md` (anthropics/claude-plugins-official) states the rule for a domain D and a property φ:

- "∀ S ∈ D, φ(S)" over a smaller D is weaker. There are fewer obligations, since shrinking under ∀ drops requirements.
- "∃ S ∈ D, φ(S)" over a smaller D is stronger. There are fewer candidates, since shrinking under ∃ drops witnesses.

Backwards strength claims swap these two cases. Her students can catch the swap by saying the statement aloud with the quantifier explicit.